**Q: I'm writing our onboarding checklist and don't know whether "verify EFS eligibility" should be a step for every new customer or only some. Which is it?**

Split the checklist by offering, because Enterprise Frontier Safeguards (EFS) eligibility follows each offering's classification.

For a promptable offering, make it a step for every customer you intend to serve with EFS. Only eligible end customers can be served with EFS, and they must be eligible at the time you first serve them.

For a non-promptable offering on Claude Platform, all end customers can be served with EFS. Eligibility is required only of those who store their own safety data and review their own Safety Cases. If the non-promptable offering runs on a cloud platform, Claude Platform on AWS included, ask your account team which requirements apply before creating user profiles.